`ContentBlock` is the Python Agent SDK's union type covering all content blocks. It has six members: `TextBlock` for text, `ThinkingBlock` for thinking content from models with thinking capability, `ToolUseBlock` for a tool use request, `ToolResultBlock` for a tool execution result, and the two types `ServerToolUseBlock` and `ServerToolResultBlock`.

```python
ContentBlock = (
    TextBlock
 | ThinkingBlock
 | ToolUseBlock
 | ToolResultBlock
 | ServerToolUseBlock
 | ServerToolResultBlock
)
```